**Q: Plugin has hooks. Are those sandboxed?**

They aren't. A Claude Code plugin's hooks run as shell commands at points in Claude Code's lifecycle, for example before a tool call or after one. Command hooks run with your full user permissions, and Claude Code runs hooks outside the sandbox. The sandbox and your permission rules cover the tool calls Claude makes, and a hook is code the plugin runs by itself. Before installing, open `hooks/hooks.json` in the plugin's directory to read the command each hook runs, since knowing that a hook exists doesn't tell you what it executes.